A skill committed to a GitHub repository midway through a Claude Managed Agents session (beta) is not discovered by that session. Skill discovery happens once per session, against whatever was checked out when the session began. Mounting the repository as a `github_repository` resource is what triggers the loading, and the skills have to be in the repository's root `.claude/skills` directory.